A volunteer who runs communications for a neighborhood bike co-op wants to start posting on Mastodon without paying for promotion. She uses Claude for writing and would like one add-on built for that network instead of a pile of separate prompts.

The Claude marketplace lists a plugin for this, named Mastodon Posts Skills - Automations.app. It is made by Automations.app and bundles 12 practical Mastodon Agent Skills aimed at organic fediverse posting, meaning unpaid posts on Mastodon and the network of servers it belongs to. Individual skills in the bundle carry names such as `mastodon-media-alt-text` and `mastodon-instance-norms-review`. To get the plugin, she opens its marketplace page at https://claude.com/marketplace/plugins/mastodon-posts-skills-automations-app and uses the "Add to Claude" link, which opens in a new tab.